Jamal asked Claude to write him a small helper related to his git branches during an interactive Claude Code session. Claude finished the code, but it never loaded, and Jamal missed the prompts that would have let it run.

The helper is a mod, and those prompts asked whether to enable hot reloading for mods Claude writes. Once that question ends three times without an answer picked, hot reloading stays off and Claude Code stops asking.

He can still run the mod. First he copies its directory out of the mods folder, for instance to `~/mods/git-branch`. Then, in his shell, he starts a new session and points `--plugin-dir` at the copy:

```bash
claude --plugin-dir ~/mods/git-branch
```

An interactive session started with `--plugin-dir` hot-reloads that plugin directory.